**I'm new to product work and just finished a round of user interviews, plus we ran a survey. Is there something in Claude's Product Management plugin that helps make sense of it all?**

The command to use is `/synthesize-research`. It is part of the Product Management plugin in the Claude marketplace, and it turns interview notes and survey data into structured insights. Both kinds of material you have, the notes from your interviews and the data from your survey, are inputs that the plugin's listing names for this command. Synthesizing user research is one of the activities in the product management workflow that the plugin covers, alongside feature specs, roadmaps, stakeholder communication, competitor analysis, and product metrics.